Hana is a contractor adding a weather-map feed to a Windows broadcasting tool. Her pictures are already converted to YUV and sitting in memory, and she needs the exact call that pushes one of them to the people in the Zoom session.

That call is `sendVideoFrame` on `IZoomVideoSDKVideoSender`, the sender object that the Zoom Video SDK passes to a custom video class in `onInitialize`. As documented in the Zoom plugin's Windows Send Raw Video example (anthropics/knowledge-work-plugins), it returns `ZoomVideoSDKErrors` and takes seven parameters: three buffers followed by four integers.

```cpp
ZoomVideoSDKErrors sendVideoFrame(
    char* frameBuffer,     // Y plane or full frame
    char* uBuffer,
    char* vBuffer,
    int width,
    int height,
    int frameLength,
    int rotation
);
```

`frameBuffer` holds the Y plane or the full frame, and `uBuffer` and `vBuffer` hold the U and V planes. The example's send loop compares the result with `ZoomVideoSDKErrors_Success` and prints the code on failure.